Tomasz is a solo developer working on an agent that tidies up old PHP sites. Nothing is broken, but he has no colleagues to ask whether his design makes sense, and he would like to hear how other people approach similar projects.

The Claude Developers Discord is the community for this. It connects developers who are building with the Claude Agent SDK, Anthropic's toolkit for programmatically creating AI agents with Claude Code's capabilities. Members can get help, share feedback, and discuss their projects with each other. Tomasz joins at https://anthropic.com/discord and describes his agent there. If he later finds a bug in the TypeScript SDK or wants a new feature, that belongs in a GitHub issue in the `anthropics/claude-agent-sdk-typescript` repository.